Daniel, a freelance researcher, needs his agent to sign up for a few outside web services under an identity of its own. He has also lost track of which of the agent's addresses is already registered where.

Both needs are covered by `agentid`, a component of the AgentMail plugin in the Claude marketplace. AgentMail gives an agent its own email address, and `agentid` builds on that: it creates accounts for an agent at third-party services with AgentID, using an AgentMail inbox as the agent's identity. The same component lets a user see where each inbox already has an account. For Daniel, this means the new sign-ups are tied to the agent's AgentMail inbox, and he can check an inbox's existing accounts before creating another one.